Ravi sets up laptops for new engineers with a shell script. One step installs a Claude Code plugin that needs the address of the team's internal service, and until now he has left a note asking each person to enter it later.

That address is one of the plugin's `userConfig` options, the settings a plugin declares in its manifest. `claude plugin install` doesn't prompt for these values in the shell, but it saves any value passed as `--config KEY=VALUE`:

```shell
claude plugin install my-plugin@my-marketplace --config api_url=https://example.com
```

Each option takes its own `--config` flag, so a plugin with three options needs three flags. Ravi can check his work in the install output: when every option is set, it carries no `not yet set` line.